On-demand runners are an alternative to a fixed fleet in Claude Code self-hosted environments, a public beta on Team and Enterprise plans that runs cloud sessions on your infrastructure. This model boots one runner per session. A separate, stateless subcommand called the orchestrator polls Anthropic for spawn requests, with one request for each session that is queued and has no runner available. For every request it runs your `spawn-runner` hook, and the hook submits a workload to your platform, such as a Kubernetes Job, an EC2 instance or a Nomad dispatch.